ToolUniverse is designed so that every step of an AI scientist's work is inspectable. AI scientists, the research agents built in this ecosystem, compose end-to-end workflows that connect datasets, models, and analysis pipelines. They record inputs and outputs before they choose the next action. Claude uses ToolUniverse through a desktop extension in the Claude Desktop App.